**Q: After upgrading our main model from Claude Haiku 4.5 to Claude Sonnet 5.6, every call with the advisor tool returns 400. The advisor is Claude Opus 4.8, unchanged. What happened?**

Claude Opus 4.8 isn't an advisor that Claude Sonnet 5.6 accepts. With the advisor tool, which is in beta, any advisor outside this list causes a 400 error:

- Claude Opus 5.6, Claude Opus 5.5 or Claude Opus 5
- Claude Fable 5.2, Claude Fable 5.1 or Claude Fable 5
- Claude Mythos 5.2, Claude Mythos 5.1 or Claude Mythos 5
- Claude Sonnet 5.6 itself

Pick one of those as the replacement. Claude Sonnet 5.5 won't work either. Also expect the advice to arrive encrypted in an `advisor_redacted_result` block, which your code can't read.